**`with-network-secrets`**

`with-network-secrets` is a prefix for commands in the setup script of a Claude Code cloud environment. The setup script runs before Claude starts working, and a network secret is an API key or token stored on an Anthropic-hosted environment. Putting the prefix before a command sends the secret with the request that command makes. The request's host has to match one listed on the secret.

```text
with-network-secrets curl https://api.example.com
```